**Q: We supply the server certificate for our Claude Enterprise MCP tunnel ourselves. A teammate insists rerunning setup will still sort out our certificate trouble. True?**

No. When the tunnel's certificate option is your own server certificate, setup doesn't run, so there is nothing to rerun. That option is mandatory for `kubectl apply` deployments, which means setup doesn't run for those installs either.

Don't confuse this with using your own certificate authority (CA), which is a separate option. With your own CA, setup can still run: Helm installs add `--set setup.force=true`, and Docker Compose installs use `docker compose run --rm -T setup` with no token.

If you lose `data/` on Docker Compose while using your own server certificate, the repair is to copy the current certificate in rather than to run setup.